**Can a CA used for other services sign the MCP tunnel's new certificate?**

The procedure for a Claude Enterprise MCP tunnel with a supplied server certificate says to dedicate the replacement certificate authority (CA) to the tunnel, so create one for that purpose rather than sharing a CA with other services. Make a fresh directory for its certificate as well, and store the certificate there with the name `ca.crt`.